Quotes at a moving company come from a "surveyor" agent that is sometimes handed one house directly and sometimes used inside a bulk job. The developer's usage report sorts threads by their `agent` field and lumps both kinds together.

In Claude Managed Agents (beta), an agent listed in `workflows.predefined_agents` appears on a dynamic workflow run's thread as its snapshot, exactly as on a thread delegated to a roster agent (one the coordinator can hand work to). Only `workflow_run_id` separates the two. It is set on each of the run's threads and on the `session.thread_created` event announcing each one. Every other thread, and its creation event, has `null` there.

```python
# Python; event is parsed JSON
if event["type"] == "session.thread_created":
    run_id = event["workflow_run_id"]
    bucket = "not in a run" if run_id is None else run_id
```

The same value groups all the threads of one run together.